**Q: Surely talking to a Claude Managed Agents agent means writing a program first? I only want a quick manual test.**

A shell is enough. Provided that an agent and an environment already exist, three `ant` CLI commands cover the whole exchange:

1. `ant beta:sessions create` starts the session. You pass it the agent and environment IDs, and it returns a session `id`.
2. `ant beta:sessions:events send` posts your user message to that session.
3. `ant beta:sessions:events list` reads the conversation, which you run after the agent has replied.

The second and third commands identify the session through `--session-id`, using the `id` from the first command's output.